**Q: I like to do my homework before signing anything. What should I have read or planned before accepting the Enterprise Frontier Safeguards terms?**

Two things to read, and one thing to plan if it applies. Start with what getting access to Enterprise Frontier Safeguards (EFS) changes. Then review what can block EFS for your internal organization, meaning the organization that holds your company's own use of Claude as opposed to your customers' traffic.

The planning item concerns protected health information (PHI). If your customers' traffic includes any, work out how to split the traffic with PHI first, ahead of accepting. All of this belongs to step 1 of preparing to offer EFS on Claude Platform, before you accept in the Verification Portal.